**The `--count-tokens` flag of `drop_block_probe.py`**

`--count-tokens` redirects the Python replay script `drop_block_probe.py` to the Claude API's `/v1/messages/count_tokens` endpoint, which charges nothing and samples nothing. Paired with `--mode error`, it turns every preserved-thinking break (a replayed thinking block that no longer matches its conversation, on models such as Claude Fable 5.2) into a 400:

```text
python3 shared/preserved-thinking-migration/drop_block_probe.py captures/ --yes --count-tokens --mode error
```

Run this pass over the captured conversations first, and only afterward pay for a replay through `/v1/messages`.